**My long Claude Code sessions seem to forget our project conventions partway through. Can I get them restated automatically?**

You are probably hitting compaction. Once the context window fills, Claude Code summarizes the conversation to make room, and that summary can drop details you care about. A hook, which is a shell command Claude Code runs at a set point in its lifecycle, can put them back. Register one on the `SessionStart` event and give it the matcher `compact`, so it fires after each compaction. This works because any plain text the hook's command prints to stdout gets added to Claude's context. Print your critical reminders from that command and Claude sees them again every time the conversation has been compacted.